**Q: Cowork has built-in safeguards. Can I start a task and never look at what Claude did?**

No. Members who use Cowork on a Team or Enterprise plan should monitor Claude for suspicious actions. Anthropic's safety measures for Cowork include model training and content classifiers, but prompt injection attacks remain possible despite them. Because Cowork is agentic and has internet access, it carries risks that call for a person's attention on top of those measures. Keep an eye on the actions Claude takes in your tasks, and if any of them looks suspicious, report the behavior immediately.